Noor, a founder's assistant at a fintech company, is staring at a blank message and wants a ready skeleton of headings for the all-staff recap.

An example format closes the company newsletter guide in the internal-comms skill of Anthropic's anthropics/skills GitHub repository. It has four sections, and each heading begins with an emoji code, a name written between colons. In shortened form it looks like this:

```
:megaphone: Company Announcements
- Announcement 1

:dart: Progress on Priorities
- Area 1
    - Sub-area 1

:pillar: Leadership Updates
- Post 1

:thread: Social Updates
- Update 1
```

Only Progress on Priorities uses nested bullets, with areas and sub-areas beneath them. The full example shows three items per section and three sub-areas under each area. Noor replaces the placeholders with her company's announcements, priority areas, leadership posts and social updates.